**Why would a long conversation lose its train of thought after I hand it from Claude Fable 5.2 to another model? No errors in the logs, and I pass every block along.**

Sending the blocks isn't enough if the receiving model can't use them. Thinking blocks hold the reasoning that Claude Fable 5.2 has done in the conversation, and most other models can't read the ones it produces. A handoff can therefore lose that reasoning.

Clean logs don't rule this out. When a conversation goes from Claude Fable 5.2 back to Claude Fable 5.1, for example, the thinking blocks are dropped with no error at all. Before relying on a handoff from `claude-fable-5-2` to any particular model, check whether that specific switch keeps the reasoning.